**Inside the `container` object**

The `container` object in a programmatic tool calling response from the Claude API holds two values: `id`, which identifies the code execution sandbox running Claude's script, and `expires_at`, a timestamp.

```json
{"id": "container_xyz789", "expires_at": "2026-01-20T14:30:00Z"}
```

`expires_at` is a shorter rolling value. It does not report the 30-day limit, which is counted from the container's creation. Programmatic tool calling, where Claude's code calls your tools, requires the code execution tool at `code_execution_20260120` or later.